**A rejected request traced to duplicate tab IDs**

Everything works in a scholarship-search agent until a site opens a pop-up tab, and then the Claude API rejects the next request. The team's home-built driver, the code that operates the browser, gave the new tab an ID already in use. The SDK raised no complaint along the way.

The tabs appear in the state report that a browser toolset driver supplies through the `_browser_state` method in Python or `browserState` in TypeScript. The browser toolset, in beta in both SDKs, doesn't check that tab IDs are unique or how many tabs there are. It also doesn't always check that one tab is active. The API enforces those rules and rejects a report that breaks them.

The fix belongs in the driver. Before returning a report, it should make sure that every tab ID is unique, that the tab count is within the API's rules, and that one tab is active.